**Architecture decision record: which traffic goes to Claude Mythos 5.2**

*Context.* Our organization applied to the Anthropic verification program that covers our use case and was verified, which is the condition for using Claude Mythos 5.2. A partner team in another company has not been verified. We need a routing rule for three kinds of traffic.

*Options.* Context size and output size do not separate the candidates, since Claude Mythos 5.2, Claude Fable 5.2, Claude Opus 5.6, Claude Sonnet 5.6 and Claude Haiku 5.5 each offer a 1M-token context window and 128K max output. Price per million tokens (MTok) does separate them.

| Model | Input / output per MTok | Cache read share of base input price |
| :-- | :-- | :-- |
| Mythos 5.2, Fable 5.2 | $8 / $40 | 2.5% |
| Opus 5.6 | $4 / $20 | 5% |
| Sonnet 5.6 | $2 / $10 | 5% |
| Haiku 5.5 | From $0.10 / $0.50 | 10% |

*Decision.*

- Work under our verified use case goes to Mythos 5.2, at double the Opus 5.6 rate and quadruple the Sonnet 5.6 rate.
- Routine, uncached, output-heavy work goes to Sonnet 5.6 to keep cost down.
- The partner team plans around Fable 5.2, which is the same model as Mythos 5.2 with the same specifications and pricing.

*Consequences.* The cost model must store a prompt cache read percentage for each model. Among older versions, Claude Mythos 5.1 and Claude Fable 5.1 also read at 2.5%, Claude Opus 5.5 and Claude Sonnet 5.5 read at 5%, and any model with no reduced rate reads at 10%. Cached prefixes narrow the price gap: a read costs $0.20 per MTok on both Mythos 5.2 and Opus 5.6.